**Model availability of the task-tracking tools in Claude Code**

`TodoWrite`, `TaskCreate`, `TaskGet`, `TaskUpdate` and `TaskList` are Claude Code's task-tracking tools. By default they are available only on Claude Opus 4.7, Claude Sonnet 4.6, Claude Haiku 4.5 and earlier models. Every other model gets them only if you opt in, and that includes any model ID that Claude Code doesn't recognize. This default set holds for Claude Code v2.1.268 and later. The TypeScript Agent SDK bundles that Claude Code release starting with SDK v0.3.268.